**Getting spans from the Claude API itself**

A team may see spans from its Go or Ruby service yet none from the API side. The Claude SDK emits spans in seven languages (C#, Go, Java, PHP, Python, Ruby, and TypeScript), but API spans take a separate step: adding an OpenTelemetry destination in the Claude Console. Both parts belong to OpenTelemetry export, a beta feature released on October 14, 2026, for tracing Claude Managed Agents sessions and Messages API requests in an observability platform.